**Worked example: moving a live Linked billing app to a new domain**

A team runs an **Active** Linked billing app, which uses the Claude Platform OAuth beta to bill Claude API requests to customers' linked organizations. The team doesn't have invoiced billing. It is moving from `example.com` to `example.org`, a domain its organization hasn't yet proven with a DNS record.

An admin opens the app in the Claude Console, edits the homepage on the **Appearance** tab and edits the redirect URIs on the **Settings** tab. Clicking **Save changes** opens a dialog box, and nothing is saved yet. The dialog box displays **Prove your domain**. For each domain it names, one at a time, the admin adds the DNS TXT record, clicks **Check**, waits for **Proven**, and clicks **Next domain** or **Continue**. **Save and send** then stores the change and sends it to review.

The new homepage takes effect right away, so customers see it before Anthropic finishes. The status reads **In review**, and the admin who saved the change is the one Anthropic usually emails with the result.

During the wait, linked customers stay linked and their billed requests keep working. One customer unlinks and finds that relinking is possible only through a person on the app's **Test users** list. Another customer wants to adjust a spend cap, and that change follows the rules for caps while testing.

The admin then tries to add a redirect URI on a third domain that isn't proven. The Console refuses and offers no proof step: while the status is **In review**, the homepage and all non-local redirect URIs must already be on the organization's proven domains. That addition has to wait until the review ends.